**Q: I have accounts scattered across a lot of institutions. Is there a cap in Claude's Personal Finance, and where do I add the next one?**

The cap is 16 linked banks. Once you hit it, you have to unlink one bank before Claude will let you link a different one.

Where you add a bank depends on the device. On the web and in Claude Desktop, click "Link another account" at the top of the Personal Finance page. In Claude for iOS and Claude for Android, tap the gear icon at the top right of the page, and then tap "Link another account." Personal Finance is a beta feature, available in the US only on Pro, Max, and Ultra plans.